Correct calculations, a clear line between what the evidence shows and what was assumed, and an analysis that supports its recommendation are the three things a model must deliver on business analysis tasks at one consultancy. On many of the tested tasks, Claude Opus 5.5 delivered them at low effort. The finding and the three-part test both come from Deloitte, which uses them to find the lowest effort setting that consistently meets its quality standard for this kind of work.